**@zoom/videosdk-react**

`@zoom/videosdk-react` is the official React library for the Zoom Video SDK. The Zoom plugin's video-sdk/web skill lists four hooks that it provides: `useSession`, `useSessionUsers`, `useVideoState` and `useAudioState`. The library also includes two pre-built components, `VideoPlayerComponent` and `ScreenSharePlayerComponent`. The skill's guide to the library is the React Hooks page at `examples/react-hooks.md`.